**Removing an RBAC Group programmatically**

When a Claude Enterprise organization wants to get rid of an RBAC Group through the Claude API, it sends an HTTP DELETE to the group's own URL, `/v1/organizations/rbac_groups/{rbac_group_id}`, filling in the ID of the group. That operation is named Delete RBAC Group. Organizations that are not on Claude Enterprise have no access to it, since the whole RBAC Groups API is limited to Enterprise. Groups with source type `"scim"`, which an identity provider provisioned, stay undeletable through it as long as a directory is connected.